**"Too many attendees (max 10)" as a model of a descriptive tool error**

"Too many attendees (max 10)" is the message an example calendar tool returns to Claude, flagged with `is_error`, when an invite list exceeds its cap. The wording states both the problem and the limit, which gives Claude something to work with. In the example agent on the Claude API, `claude-opus-5-6` is asked to schedule an all-hands for 15 people and receives this error. It tells the user that the calendar allows only 10 attendees per event, then offers to split the meeting into two sessions or to prioritize 10 people.